An IT administrator on an Enterprise plan gets a screenshot from an analyst: `Usage credits required for 1M context`, with no slash command anywhere in the hint. The administrator's internal help note tells people to look for one, so she suspects the text was cropped.

It wasn't. The analyst is using Claude Code in a session that the Claude Desktop app runs, and there the hint names no commands. It points at the claude.ai usage settings page. On Team and Enterprise plans it says to turn on usage credits at claude.ai/admin-settings/usage or to ask your admin, which is why the analyst wrote to her.

The error means the request needs the 1M-token extended context window and the plan includes it only through usage credits. The administrator can turn them on at claude.ai/admin-settings/usage.